`settings = {}` on a Claude Tag channel or workspace resource in Terraform clears five settings: `enabled`, `instructions`, `model`, `environment_id`, and `guest_policy`.

```hcl
settings = {}
```

Both resources require `settings`, and any of the five that you omit is cleared, whereas a direct request to the Claude Tag API (beta, Claude Enterprise organizations only) leaves an omitted setting unchanged. The channel or workspace then inherits the cleared setting, and the old value is unrecoverable. If a restricted runner pool is stored in `environment_id`, an apply that would clear it fails with `runner_pool_restricted`.